A workflow run, in the dynamic workflows feature of Claude Managed Agents, is the phased execution of many agents that an agent starts, and it executes in the background. The feature is on for every team. An agent's configuration enables it with `workflows: {type: "enabled"}` under `multiagent`, and a line in the agent's system prompt says when a run should begin.